# MCP Events: letting agents act on things nobody asked about

The Model Context Protocol (MCP) is request-driven: a user or a model asks, and a server answers. Much of what an agent should act on happens outside that exchange, such as an email arriving, a push landing in a repository or a production incident starting. MCP Events is the official extension for these cases, identified as `io.modelcontextprotocol/events`. A client subscribes to upstream events with arguments, and an agent reacts when they occur, even with no user present.

## Status

MCP Events is in Beta. The proposal behind it, SEP-3415, is Final. The Tasks and Events Working Group maintains the extension, and the full specification lives in the `modelcontextprotocol/ext-events` repository on GitHub.

## Why notifications were not enough

MCP already had `notifications/resources/updated` and the `list_changed` family, and they fall short in three ways.

1. They report only that a URI or a list changed. With no subscription arguments, no payload schema and no payload, they cannot say "a P1 incident was created for service X".
2. They travel only over an open `subscriptions/listen` stream, so a client that is not connected gets nothing.
3. They have no cursor, meaning a saved position in the stream. Whatever happens during a disconnect is lost, and the client cannot detect the loss.

Events adds arguments, payloads, cursors and delivery modes that work without a live connection.

## Typical uses

Three kinds of work suit the extension. The first is reacting to upstream activity, including new messages, repository pushes, payments, incidents and calendar changes. The second is waking background agents that run unattended. The third is narrowing a large stream with arguments, as in "email from this sender".